**Q: My colleague clicked Approve in GitHub's review UI and the `agent-approval-check` status didn't change. So native reviews are ignored and only `/approve` comments work, correct?**

No, native approving reviews do count toward the threshold. They just don't trigger a run on their own. Agent Approval Check, the action in anthropics/claude-code-action that requires human approvals on agent-authored PRs, re-evaluates on every new push or comment. Your colleague's review gets picked up the next time the workflow runs, on a push or an `/approve` comment.

Pushes have a side effect. A push moves the head SHA, the identifier of the PR's latest commit, so earlier `/approve <old-sha>` comments are flagged stale.